Wedding seating is the whole business of one small startup: a planner supplies a guest list, and an agent returns a table chart. The developer currently pastes the guest list into a message and cuts the chart out of the reply text, and wants real files in both directions.

For Claude Managed Agents, the Files API covers both. On the way in, it uploads and manages files that serve as session resources. On the way out, it downloads files that the agent wrote to `/mnt/session/outputs/`. In the TypeScript SDK, the calls sit under the beta namespace:

```ts
// In: the guest list, for use as a session resource
await client.beta.files.upload({ file });

// Out: what the session wrote, then one file's contents
await client.beta.files.list({ scope_id, betas: ["managed-agents-2026-04-01"] });
await client.beta.files.download(id);
```

The agent should save the chart under `/mnt/session/outputs/`, since a list filtered by `scope_id` shows that session's files from that directory.